**Q: Autocomplete in my editor lists constants for older Claude models, but nothing for Sonnet 5.6. Did I get the name wrong?**

If your SDK doesn't define a constant for Claude Sonnet 5.6, update it. The latest version of your SDK is where you get the model's constant, so install that version and look again.

The model's ID on the Claude API is `claude-sonnet-5-6`, which is fixed and has neither a date suffix nor a separate alias. In the Python SDK, a Messages API request can pass that ID as a string:

```python
client = anthropic.Anthropic()

response = client.messages.create(
    model="claude-sonnet-5-6",
    max_tokens=4096,
    messages=[{"role": "user", "content": "Outline a release plan"}],
)
```